**I'm in Go, looking for `retired_keys` on a project's data controls, and a teammate on Java can't find `expires_at`. Are the names different in the SDKs?**

They are. The data controls API (beta, called on the Claude API) reports old keys and buckets for Enterprise Frontier Safeguards (EFS) on Google Cloud's Agent Platform, and four SDK languages spell the fields differently:

| Field | Java, PHP | C#, Go |
|---|---|---|
| `retired_keys` | `retiredKeys` | `RetiredKeys` |
| `retired_buckets` | `retiredBuckets` | `RetiredBuckets` |
| `expires_at` | `expiresAt` | `ExpiresAt` |

In Go you want `RetiredKeys`, and your Java teammate wants `expiresAt`. The retired fields list keys and buckets that EFS no longer uses for new data, and the expiry field gives the time until which you must keep each one.